Getting skills from a GitHub repository into a Claude Managed Agents agent takes one step: start a cloud-sandbox session with the repository mounted. In Python, that means passing a resource of type `github_repository`, with the repository URL, a mount path and a token, to the beta method `client.beta.sessions.create`, together with the IDs of a previously created agent and environment.

```python
repo = {
    "type": "github_repository",
    "url": "https://github.com/org/repo",
    "mount_path": "/workspace/repo",
    "authorization_token": "ghp_your_github_token",
}

session = client.beta.sessions.create(
    agent=agent.id,
    environment_id=environment.id,
    resources=[repo],
)
```